**Sorting a router's findings into bugs and trade-offs**

An engineer reviewing a Claude API harness that moves conversations between Claude Fable 5.1 and an older model needs to know which findings to file as bugs. If the older model simply could not read the replayed thinking blocks, no code misbehaved: that is reasoning lost by routing, shown as `model_binding_mismatch`, and the owner chooses whether to accept it. If the switch made the harness alter earlier content, such as leaving a fallback banner in `system` from then on, the finding is a history edit triggered by the switch, and that one is a harness bug.